**`chat_cowork_unified_metrics` in Get Plugin Usage**

`chat_cowork_unified_metrics` is an optional object in the Claude API's beta Get Plugin Usage response (`GET /v1/organizations/analytics/plugins`). It reports plugin use recorded while members had Chat and Cowork unified turned on, meaning Cowork's features inside claude.ai chat. A count in it is null in date-range mode where it cannot be computed. The whole field is omitted from the response where Chat and Cowork unified is not available.

```json
"chat_cowork_unified_metrics": {
  "distinct_session_plugin_used_count": 0
}
```